Every season, a youth soccer league's `gen.py` assembles a scheduling assistant's definition from team rosters, and now and then it crashes halfway. The volunteer developer wants the output sent to the Claude API only when the script finishes cleanly. With the `ant` CLI, the pattern is to capture the output in a variable and pass it as a here-string (bash and zsh):

```sh
body=$(python3 gen.py) && ant beta:agents create <<<"$body"
```

The `&&` keeps `ant` from running if the generator fails. Capturing first matters because `ant` waits at most 10 ms for stdin and can miss output from a running command.

One exception applies. A here-string can put the body in a temp file, so when a required field holds a secret, use `printf '%s' "$body" | ant ...` instead. If `ant` misses that body, it stops and sends nothing.